Thinking and effort settings are part of what a Claude API prompt cache entry is matched on, because the API renders both into the prompt. Prompt caching is a prefix match on the exact bytes of that rendered prompt. A pre-warm request, which is a call with `max_tokens: 0` that writes the cache before users arrive, should therefore carry the same thinking and effort settings as the real traffic. If the settings differ, the pre-warm can store an entry that no real request ever hits, even when the system prompt text is identical.